**Q: Which regulation does the Clinical Trial Protocol skill use to decide whether a device counts as significant risk?**

It uses 21 CFR 812. In the IDE/Clinical category of its FDA device resource table, the Clinical Trial Protocol skill from Anthropic's anthropics/healthcare repository names 21 CFR 812 as the resource for determining SR/NSR status, meaning significant risk or non-significant risk. IDE is the regulatory pathway the skill supports for medical devices. The same category holds a second entry, the FDA's Clinical Trials Overview page, which the skill lists for trial design guidance. Both resources belong to the device-specific research, which runs only when the intervention type is "device".